**How do I block a whole host from being used as an MCP server?**

I put `https://staging.example.com/*` in Claude Code's `deniedMcpServers`, yet a server at `https://staging.example.com:8443/api` still connects. Shouldn't a deny rule cover the entire host?

Deny rules treat ports just as allowlist entries do. Your pattern spells out the hostname and gives no port, so it blocks `https` servers on port 443 only, and the server on 8443 is untouched. Pick the entry by what you need to block. `https://staging.example.com:*/*` stops `https` servers on that host on every port. To block the host over any scheme and on any port, wildcard both parts:

```json
{
  "deniedMcpServers": [
    { "serverUrl": "*://staging.example.com:*/*" }
  ]
}
```